Some Compliance API 500 errors repeat identically however often the request is sent, so retrying them gains nothing. Clients built on the Anthropic SDK skip those retries with no extra work, while a general-purpose library that retries all 5xx responses has to be told to stop. The signal for a deterministic failure is the response header `x-should-retry` set to `false`.